**Refusals and API errors: same file or different files?**

*I'm tagging failures in my Claude app's eval. Do a refusal and an API error get recorded in the same place?*

They go in different places. A refusal is a graded outcome, so it gets a normal row in `results.jsonl`, with its failure class in `grade` or in the row's `meta`. An API error after retries, a tool exception or a grader crash is a harness failure, and that can go in an errors sidecar file, `errors.jsonl`.

One rule is firm: a harness failure must never occupy the `(case, rep)` slot in `results.jsonl`, meaning the entry for one repetition of one case. Resume skips whatever is already written there, so that case would never be re-run.